**Code review: a client-side throttle for a Ruby service that calls the Claude API**

A pull request adds settings for pacing calls to the Messages API (`POST /v1/messages`). The environment variable is the team's own.

```ruby
# Pacing for Claude API calls. Algorithm on Anthropic's side: unknown.
RPM_LIMIT = Integer(ENV.fetch("OUR_CLAUDE_RPM"))
```

**Comment 1: one dimension is missing.** A Claude API rate limit caps two quantities: requests per minute (RPM) and tokens per minute (TPM). This change tracks only RPM. Both maximums belong to the organization's usage tier, the level that groups its limits, so please add a TPM setting beside the RPM one. The Token Counting API (`POST /v1/messages/count_tokens`) counts the tokens in a message before it is sent, which helps with managing rate limits.

**Comment 2: say where the values come from.** Whoever sets these variables should copy them from the Rate limits page in the Claude Console, https://platform.claude.com/spending/rate-limits. Put that address in the comment.

**Comment 3: the algorithm is known.** The Claude API does its rate limiting with a token bucket algorithm. Replace "unknown" with that.

**Comment 4: keep the values configurable.** Reading them from the environment is the right call, because an organization can request higher limits and the numbers may then change.

**Comment 5: the HTTP layer.** The description mentions writing a custom HTTP wrapper next. Ruby already has a client SDK for the Claude API, as do Python, TypeScript, C#, Go, Java and PHP. A Rust SDK exists too and is in beta.

Suggested revision:

```ruby
# Claude API rate limiting uses a token bucket algorithm.
# Values: https://platform.claude.com/spending/rate-limits
RPM_LIMIT = Integer(ENV.fetch("OUR_CLAUDE_RPM"))
TPM_LIMIT = Integer(ENV.fetch("OUR_CLAUDE_TPM"))
```